**Symbols on received events: `type`, `evaluated_permission`, `stop_reason.type` (Ruby)**

Symbol is the Ruby class that the Anthropic SDK uses for `event.type` on events received from a Claude Managed Agents (beta) session. Types containing a dot need the quoted-symbol literal, as in `:"agent.message"`; the plain string `"agent.message"` is the wrong thing to compare against. The permission outcome of a tool call and the stop reason of an idle session follow the same convention.

```ruby
event.type == :"agent.message"
event.evaluated_permission == :ask
event.stop_reason.type == :requires_action
```